On a company laptop, an ML engineer finds that her default Python is the wrong version for a benchmark she wants to install. Downloading a new one looks like the quick fix.

The τ-bench setup guide for Anthropic's Picking the Right Model workshop tells Claude Code to hold off when `python3` is not 3.12 or 3.13. It should first list the interpreters already installed and pick whichever satisfies the requirement with the fewest workarounds:

```bash
which -a python3
uv python list
pyenv versions
```

In the guide's words, "The existing environment is data, not an obstacle."

If nothing qualifies and a new interpreter is downloaded, it should be verified with `python3.12 --version` before anything is built on it. OS security policy, corporate endpoint tooling or quarantine flags can block downloaded binaries, and the resulting failure (SIGKILL, exit 137) does not explain why.